Uncached input, cached input, cache creation and output are the four kinds of tokens that a Claude Console organization can measure across all of its Claude API usage. The same report can divide that consumption by service tier, by workspace or by model, so an admin sees where the tokens went. It comes from `/v1/organizations/usage_report/messages`, called with Admin API credentials. That path belongs to the Usage and Cost API, which is legacy; the beta Usage and Cost Analytics API is the choice for anything newly built.